**Q: If I let Claude search the web from my Messages API app, is it the whole internet or nothing?**

You have more control than that. The web search tool, one of the tools Anthropic provides for Claude, can be limited to the sites you choose. As the developer, you give Claude the tool and decide which sites it's limited to.

The Claude Academy course "Tool use with the Messages API" teaches how to give Claude the web search tool with such a limit. It's intended for developers whose tool use already works, meaning Claude calls a tool they defined, their code runs it, and the result returns to Claude. Trying the technique yourself takes an API key from a Claude Console account.